`awsAuthRefresh`, the configured command for refreshing AWS credentials, decides how you recover from Claude Code's `AWS credentials expired or invalid` error. When it is set, the message names the command. Run it in another terminal, finish the browser sign-in, and retry:

```bash
aws sso login --profile myprofile
```

When it isn't set, refresh whichever AWS credential you use on your own: your SSO sign-in, access keys, API key, or proxy token. Neither path applies if the hint says credentials are managed by this environment; in that case retry or contact your administrator.